**Getting a sandboxed JVM to use and authenticate to the proxy**

To send traffic through a sandbox's proxy, a JVM needs proxy system properties and a credential. Anthropic Sandbox Runtime (srt) supplies both at JVM start on macOS and Linux: `http[s].proxyHost`/`Port` and `http.nonProxyHosts` are filled in from the proxy environment variables, Basic auth is turned back on for CONNECT tunnels, and an Authenticator is installed for the proxy endpoint. The credential itself remains in `HTTPS_PROXY`, with nothing but a jar path placed in `JAVA_TOOL_OPTIONS`. The jar at that path, loaded as a `-javaagent`, is srt's Java proxy agent.